**Q: I assumed the sensitivity analysis would get its own tab in a dcf-model workbook. Doesn't it?**

It doesn't. Anthropic's dcf-model skill (in the model-builder plugin of the financial-services repository) places the sensitivity analysis at the bottom of the DCF (discounted cash flow) sheet, at rows 87+, and says explicitly that it is not a separate sheet. Three tables are stacked vertically:

- WACC (weighted average cost of capital) vs Terminal Growth, rows 87-100
- Revenue Growth vs EBIT Margin, rows 102-115
- Beta vs Risk-Free Rate, rows 117-130

Each table is a 5x5 grid, which means 25 cells with formulas. Across the three tables Claude has 75 formulas to write, and the skill calls that total "required, not optional".